**Returning tool results to Claude by hand in Python**

When an application runs Claude's tool calls itself, each round adds Claude's content to the history as an assistant message and then the tool results as a user message, in that order. It sends the longer `messages` list back along with `tools`, and treats the first response with a different stop reason as final. The value that keeps this manual loop going is `stop_reason == "tool_use"`. Below, using the Anthropic Python SDK, `execute_tools` stands for the application's own tool-running function.

```python
def run(client, messages, tools):
    while True:
        response = client.messages.create(
            model="claude-opus-5-6", max_tokens=1024, messages=messages, tools=tools
        )
        if response.stop_reason != "tool_use":
            return response
        tool_results = execute_tools(response.content)
        messages.append({"role": "assistant", "content": response.content})
        messages.append({"role": "user", "content": tool_results})
```